Claude Managed Agents did not require Shahboz Ibragimov to be a developer, although he had assumed as a sales rep that the product was meant for developers. According to his October 2026 account, he described each agent's job in plain language, Claude wrote a few short setup scripts, and he ran those scripts from the terminal on his laptop. He reported having no infrastructure to look after since then. He also noted that the Console has a quickstart with ready-made agent templates for anyone starting from scratch.